**How skills load in two stages**

At startup, a Claude Agent SDK session discovers the metadata of skills found in user and project directories, and it waits until Claude actually invokes a skill to load that skill's complete content. Discovery happens once the filesystem settings have loaded. Which locations those settings cover is determined by one option: `setting_sources` in Python and `settingSources` in TypeScript.

```typescript
const options = { settingSources: ["user", "project"] };
```